**`SDKHookStartedMessage` and the events that never send it**

`SDKHookStartedMessage` is one of the hook lifecycle messages that the TypeScript Agent SDK adds to the `query()` stream when `includeHookEvents` is set. Certain hook events never produce it, even with that option on; `Notification`, `SessionEnd`, `PreCompact`, and `PostCompact` are examples. The two other lifecycle messages can still show up for such events. Claude Code emits an `SDKHookProgressMessage` while a command hook running longer than a second produces output, and it emits an `SDKHookResponseMessage` only on completion of a hook that runs in the background.